**What values can `ref` take on a Claude Code plugin marketplace? Branches only?**

More than branches. On a `github` or `git` marketplace source, which tells Claude Code which repository holds the `marketplace.json` file, `ref` accepts a branch, a tag, or a commit SHA. The SHA must be the full lowercase value, and the commit must be on a branch or tag. Leave `ref` out and Claude Code uses the repository's default branch.

Two conditions apply to a SHA. It requires Claude Code v2.1.324 or later, and it's refused for a marketplace that has a reserved name, such as `claude-plugins-official`.